Five consecutive resumes is the most that Anthropic's sample Go loop for Claude tool use allows for a paused turn, and a further pause ends the program with an error. Only back-to-back pauses count, because a response that stops for a different reason clears the tally. The pause in question is `pause_turn` (a server-side tool at its iteration limit), and the Anthropic Go SDK sample tracks it in an integer named `pauses`.

```go
pauses := 0
for {
    // request sent, resp appended to the history
    if resp.StopReason == anthropic.StopReasonPauseTurn {
        pauses++
        if pauses > 5 {
            log.Fatal("turn still paused after 5 resumes")
        }
        continue
    }
    pauses = 0
    // handle other stop reasons
}
```